**We're moving an agent to Claude Fable 5.2. It swaps advisors in the middle of long conversations. Could our account be exempt from the check that rejects this?**

No account is exempt on that model. The Claude API's history-editing check is enforced for every account on Claude Fable 5.2, and likewise on Claude Opus 5.6, Claude Sonnet 5.6 and Claude Mythos 5.2.

Changing the `model` or `caching` of the advisor tool (beta `advisor-tool-2026-03-01`), or removing it, is an edit to `tools` that invalidates thinking blocks already in the history. On these four models the request with such an edit returns a 400 unless `thinking.block_binding.prefix_mismatch_behavior` is `"drop_block"` (beta `thinking-binding-controls-2026-08-01`) on that request and on every later one. The recommended route is to switch advisors only when a new conversation begins.